Quotes from produce suppliers take a while, so a restaurant's purchasing assistant marks the quote call as running and lets the chef carry on typing. When the quote lands, the backend appends it to the message that already holds the chef's latest note. The Claude Messages API answers with a 400 `invalid_request_error`: `` `tool_result` blocks must come before other content ``.

The quote is a late result, meaning a `tool_result` for an async tool call that first received `status: "running"`. Here the note and the late result share one `user` message, with the note in front. For that case the fix is to move the message's `tool_result` blocks ahead of the other content:

```json
{
  "role": "user",
  "content": [
    {"type": "tool_result", "tool_use_id": "<id of the quote call>", "status": "completed", "content": "Tomatoes: 12 crates available."},
    {"type": "text", "text": "Also check basil for Friday."}
  ]
}
```

The chef's note stays in the message, now behind the result.